**Briefing: the Slideworks plugin for Claude**

Slideworks is a plugin in the Claude marketplace aimed at presentation work. Its listing says that it builds consulting-grade PowerPoint decks, and that it draws them from a library curated by Slideworks.

*What the package holds.* Two components come with the plugin. The first is the Slideworks connector, which connects to `mcp.slideworks.io`. The second is a skill named `slideworks-deck`.

*How a deck gets built.* The marketplace listing describes the work as three actions. For each slide, the plugin browses Slideworks' reference slides and core layouts. It then renders the deck on the Slideworks master. Finally, it inserts the deck once.

The per-slide wording applies to the browsing of references and layouts, while rendering and insertion are described for the deck as a whole.

*How the components relate.* The `slideworks-deck` skill builds PowerPoint slides and decks by working with the connector. In the skill's description, the connector is the part that picks curated layouts on the Slideworks master and renders them. That description also tells Claude to use the skill whenever the user asks for a deck.

"Consulting-grade" is the phrase used in both the plugin's listing and the skill's description, so it should be read as the listing's own characterization of the output.